**Q: Monorepo question. I have a CLAUDE.md at the root and more inside the package folders. Which ones does Claude Code see?**

That depends on where you start the session. Claude Code reads CLAUDE.md files (its persistent project instructions) from your working directory and from the directories above it. Nested CLAUDE.md files under your working directory are handled differently: Claude discovers them as it works with files in those folders. If you launch from the root, a package's file comes into play once Claude works with files in that package.

Watch the length of the nested ones. When a nested CLAUDE.md is over its per-file size limit, Claude receives only the start of the file, so instructions near the end won't reach it.